`policy.yaml` in the claude-quickstarts `openshell/` demo, the policy that confines each NVIDIA OpenShell sandbox, allows only the six routes used by a session with no skills and no memory store. The demo covers neither feature. As a result, `failed to download skill` in the worker log is expected, as is `DENIED` in `openshell logs` on `/v1/skills/...` or `/v1/memory_stores/...`. The worker carries on without the skill. The runbook advises baking skill files into the image and using the `docker-memory/` demo for memory.